Most of the cost multiplier in a large code migration is the review topology, and in testing the review topology was also where the catches came from. Both claims are made in the README of the Claude Code Migration Kit, which cites RUN-NOTES (the kit's `RUN-NOTES.md` file of test-run receipts) for the second. On that basis it advises judging a budget figure against what the spending purchases.